**Q: Does the Zoom Meeting SDK Windows sample read config.json with jsoncpp? I think so but want to see how it converts the values.**

It does. The sample `LoadConfig()` function in the Meeting SDK Windows reference of the partner-built Zoom plugin for Claude (Anthropic's knowledge-work-plugins repository) includes `<fstream>` and `<json/json.h>`, then streams a `std::ifstream` into a `Json::Value`. Its core lines are:

```cpp
std::ifstream f("config.json");
Json::Value config;
f >> config;

std::string jwt = config["sdk_jwt"].asString();
std::string meetingNum = config["meeting_number"].asString();

sdk_jwt = std::wstring(jwt.begin(), jwt.end());
meeting_number = std::stoull(meetingNum);
```

Fields are read with `.asString()`. The JWT becomes a `std::wstring` for the SDK, and `std::stoull` converts the meeting number. The full function prints "config.json not found" to `std::cerr` if the file does not open, and "Error parsing config.json: " plus the exception message if parsing fails.